A creative director is skeptical about AI-written copy. His worry is that it will read as flat and mechanical, and that his marketers won't trust it enough to publish. He looks for what a marketing executive who works with such tools has said. In Anthropic's case study on Copy.ai, a go-to-market AI platform, Chief Marketing Officer Kyle Coleman named the same standard: "In the content creation field, quality and creativity are critical. Marketers need to have confidence in the outputs being generated." Coleman said Claude enhanced Copy.ai's content solutions "by helping us deliver more human-like, creative content" and by empowering marketers to produce crucial materials that can significantly impact their marketing efforts. This is Coleman's assessment as an executive of Copy.ai.